Wen runs a translation agent on her own servers with `CLAUDE_CODE_SIMPLE=1` in its environment. She assumed a resumed session would keep its original instructions, yet a wording change she deployed showed up in old sessions right away.

That variable starts Claude Code in bare mode, as does passing `--bare` through the Claude Agent SDK's `extraArgs`. Outside of cloud sessions, bare mode leaves system prompt recording off. Recording is what makes Claude Code reuse the prompt from a session's first request until compaction. To turn it on, Wen sets `snapshot: true` on the object form of the system prompt:

```typescript
systemPrompt: {
  type: "preset",
  preset: "claude_code",
  append: "Keep product names untranslated.",
  snapshot: true
}
```

The `snapshot` field requires `@anthropic-ai/claude-agent-sdk` v0.3.257 or later in TypeScript, or `claude-agent-sdk` v0.2.153 or later in Python.